**I'm new to this. If someone opens a skill's folder on their computer and edits a script in a text editor, will Claude Desktop scan the edit?**

It won't. In Claude Desktop on third-party (3P), skill scanning has a model review a skill or plugin when a user saves it in the app. Changes that someone makes directly to the files of a skill or plugin on disk aren't covered. User-added skills and plugins are stored in the user's local data directory on that device, and an edit made to the files there goes unscanned. A **Pass** result that the skill received earlier therefore says nothing about what was changed on disk afterward.